Back when he first tried Claude Code, Node developer Ismail set it up through npm on his Linux box. He has since switched to the native installer and wants to know whether anything old is still lying around, since multiple installations can cause version mismatches or unexpected behavior.

On macOS and Linux there are two npm-related places to check. A legacy local npm install lives in `~/.claude/local/`:

```bash
ls -la ~/.claude/local/
```

`No such file or directory` here means nothing is installed at that location. An npm global install is separate, and npm itself can report it:

```bash
npm -g ls @anthropic-ai/claude-code 2>/dev/null
```

If either check turns up a copy alongside the native install at `~/.local/bin/claude`, Ismail keeps the native one, which is recommended, and removes the npm copy.